**Last step of the egress gateway install for self-hosted Claude Managed Agents, and the `cma` chart upgrade stopped on a conflict over `.spec.replicas`. Do I have to uninstall and start over?**

No reinstall is needed. Scale the dispatcher deployment to one replica, then repeat the upgrade that stopped:

```bash
kubectl -n cma scale deployment cma-dispatcher --replicas=1
helm upgrade cma kubernetes/chart --namespace cma -f cma-values.yaml --wait
```

The second command is the upgrade that turns on the sandboxes' side of the egress gateway on Kubernetes, after you set `egress.mode` to `gateway` in `cma-values.yaml`. Run it with the same arguments as before, from the top directory of the installed release's archive. `cma-dispatcher` is the deployment that an earlier step scales to zero when you remove the sandboxes of previous sessions.